Increasing output consistency on Claude Platform means using prompting techniques that make Claude's responses more consistent. Four of them are available: specifying the exact output format, prefilling the response (writing the first part of the `Assistant` turn), constraining the output with examples, and grounding answers in retrieval. Prefilling is not supported on Claude 4.6 and later models or on Claude Mythos Preview. When the goal is JSON that follows a schema, structured outputs is the better tool, unless the developer needs more flexibility than a schema allows.